**What does "automatic caching" mean in the Claude API TypeScript SDK? What exactly ends up cached?**

It is the simplest form of prompt caching, the Claude API feature that makes repeated context cheaper on later requests. You set one top-level field on `client.messages.create`, next to `model` and `max_tokens`, and the API caches the last cacheable block of the request.

```typescript
const response = await client.messages.create({
  model: "claude-opus-5-6",
  max_tokens: 16000,
  cache_control: { type: "ephemeral" }, // top level: automatic caching
  system: styleGuideText,
  messages: [{ role: "user", content: "Which rules cover headings?" }],
});
```

The word "automatic" refers to that selection: you don't name a block, because the rule is always the last one that can be cached. Expect full cost on the first request and a lower cost for the cached portion when later requests repeat it.